You have a file ID such as `file_011CNha8iCJcU1wXNR6q4V8w` and want that file's content from the Claude API in a .NET program. With the Anthropic C# SDK, the ID isn't the argument shown for the download call; it is placed inside a parameters object first. Import the `Anthropic.Models.Files` namespace, assign the ID, and await the download on an `AnthropicClient` named `client`:

```csharp
using Anthropic.Models.Files;

FileDownloadParams parameters = new() { FileID = "file_011CNha8iCJcU1wXNR6q4V8w" };
using var response = await client.Files.Download(parameters);
```

The parameters class is `FileDownloadParams`, and `FileID` is the property that carries the identifier.